An application that may move between cloud providers benefits from knowing which API keeps SDK tool runner support along the way. The tool runner, which executes a developer's tools when Claude calls them, is supported on the Claude API, Claude Platform on AWS, both Amazon Bedrock offerings, both versions of Claude Models on Google Cloud and Microsoft Foundry. Managed Agents is listed for only the first two. The API present on all seven, for all models and in beta, is the Messages API.